Rosa teaches an evening programming course. She wants her students to build a small interactive panel that an AI chat host can display, and she wants them to type each file themselves so they see what it does. Generating the project with a coding assistant would skip the lesson.

What the class is building is an MCP App, an interactive UI application that combines an MCP (Model Context Protocol) tool with an MCP resource. Manual setup is the route for developers who aren't using an AI coding agent, or who want to understand the setup process. It needs Node.js 20 or higher and runs in four steps:

1. Create the project structure.
2. Install the dependencies.
3. Configure the project through `package.json`, `tsconfig.json` and `vite.config.ts`.
4. Implement the server and the UI.

The faster alternative, which Rosa passes over, is an AI coding agent with the `create-mcp-app` skill.